A data engineer asks Claude to run her pipeline's test script, and where the output should be she sees a refusal about a swapped file she never touched. The Bash tool result in Claude Code begins `task output swap refused`, followed by a reason in parentheses and a path ending in `.output`.

The file belongs to Claude Code. It saves each Bash command's output to a file under its temp directory. Every time it opens one of these files, it checks that the path still leads to the file it created, with no symbolic link, extra hard link, or moved directory redirecting it. The message means that check failed, so Claude Code refused to write or read output through that path.

She can restart Claude Code with `CLAUDE_CODE_TMPDIR` set to a fresh directory. Versions before v2.1.260 sometimes showed the message with no link or moved directory present.